**Q: So in Claude for Legal, policy drafting includes the state supplements, and there's something separate that checks handbook edits against them. Do I have that right?**

You do. Both pieces are in the employment-legal plugin of Anthropic's Claude for Legal. `/employment-legal:policy-drafting` drafts an employment policy together with state supplements. The separate piece is the handbook-updates skill, which diffs handbook changes (compares the versions) and flags their impact on state supplements. One practical difference is how they are listed: policy-drafting has a slash command, while handbook-updates has none. A policy drafted this way is for attorney review and does not represent Anthropic's legal position.